An instruction such as "Explain what main.py does" reaches an agent wrapped in three layers. In Claude Managed Agents (beta), the words sit in a text block, the block sits in a `content` array, and that array belongs to an event whose type is `user.message`. The Python SDK then takes the event as one item of the `events` list:

```python
message_event = {
    "type": "user.message",
    "content": [{"type": "text", "text": "Explain what main.py does"}],
}
client.beta.sessions.events.send(session.id, events=[message_event])
```

The first argument, `session.id`, identifies the session that receives the message.